In a planning meeting for a gym-membership app, Kwame proposes adding a hosted tool server that he saw on a list in Anthropic's Claude Platform documentation. His manager asks whether appearing there means that Anthropic runs the server or vouches for it.

It means neither. The list shows examples of remote MCP servers, which provide remote access to services and tools through the MCP protocol and which developers reach with the Anthropic MCP connector API. The listed servers are third-party services designed to work with the Claude API. They are not owned, operated, or endorsed by Anthropic.

Kwame therefore evaluates the server on its own merits. He reviews its security practices and its terms, and he connects the app only if the team trusts it. For setup he relies on the connection instructions provided by the company that deployed the server.